The docs at a weather-data startup live on GitBook, and a front-end developer there wants readers to see a small custom widget inside certain pages, something the standard editor blocks don't offer. She also wants it to sign in to the company's own service.

What she is describing is a GitBook integration. The GitBook plugin in the Claude Marketplace defines integrations as apps that run inside GitBook to add custom blocks, react to events, connect external services via OAuth, and extend the editor. Her widget maps to a custom block, and the sign-in maps to an OAuth connection.

The plugin's build-integration skill is the one meant for this. Its listing says it builds, develops and publishes GitBook integrations, so it spans the work from writing the app through to publishing it.